A DevOps consultant trying several self-hosted agent demos for a client asks whether it matters where the file of created resource IDs ends up. He assumes a stray copy in a higher folder would simply sit unused.

In the `anthropics/claude-quickstarts` repository it matters. The file is `claude-lock.json`, the lockfile where `ant apply` from the `ant` CLI records resource IDs, and `ant apply` finds a lockfile in any directory above the one it runs from. Running the command from `self-hosted-sandboxes/` would leave `claude-lock.json` in that parent directory. Every demo below it would then record its IDs there, where the demo's own `start.sh` does not look. This is one reason the webhook-demo README says to run `ant apply .` from `webhook-demo/` and not from the parent directory.